**The `messages` array: who writes each entry, and in what shape**

A conversation with Claude in the Messages API is a list of entries, each with a `role` and a `content`. Three rules govern how a developer assembles that list.

The first concerns shape. When sending, `content` may be a simple string or an array of blocks. When receiving, it is an array of blocks, for example `[{"type": "text", "text": "Hello!"}]`. Because requests accept arrays, a response's `content` can be placed into the next request directly.

The second concerns fidelity. Continuing a conversation means adding the response's `content` as an `assistant` message, unchanged, followed by the new `user` message. In the Python SDK:

```python
messages.append({"role": "assistant", "content": message.content})
messages.append({"role": "user", "content": "Can you describe LLMs to me?"})
```

Extracting only the text would be a mistake. The array can contain `thinking` and `tool_use` blocks, and during tool use these must return to the API in the form in which they came.

The third concerns authorship. An earlier `assistant` entry does not have to be something Claude produced. A developer may write `{"role": "assistant", "content": "Hello!"}` between two user turns, and the request is valid. Position matters, however. Placed last in `messages`, an `assistant` entry becomes a prefill, which is text that Claude continues. Acceptance of a prefill depends on the model: Claude 4.5 and earlier models take one unless they are retired on the platform in use, and all other models respond with a 400 error.